**Q: No exceptions, no dropped connection: my Claude stream ran to the end. Can I show the text as final?**

Check `stop_reason` first, because a Messages API stream can end cleanly with an incomplete reply. In the Python SDK, take `final = stream.get_final_message()` after the loop, with `partial` holding the text you accumulated:

```python
if final.stop_reason != "end_turn":
    print(f"\n[incomplete: {final.stop_reason}]")
refused = final.stop_reason == "refusal"
reply = "" if refused else partial
```

Any value besides `"end_turn"` marks the reply as incomplete. For example, `"max_tokens"` means it hit your length limit. A `"refusal"` means Claude declined to respond, so the code discards the text by setting `reply` to an empty string. Clear that text from the user's screen too, since it was displayed as it streamed.